A mobile study app shows a blank bubble until the first words of an answer arrive, and it gives up if the wait runs long. Its backend reaches Claude through LiteLLM. The developer is switching the app to Claude Sonnet 5.6 and wants students to know that an answer is on its way.

Thinking is always on in Claude Sonnet 5.6. One migration step, which applies to every starting model, is to show progress and avoid timeouts. It is needed if any of three conditions holds: you stream thinking summaries, you use LiteLLM, or you have a client that waits for text.

The study app meets two of them, since it uses LiteLLM and its client waits for text. The developer replaces the blank bubble with a progress indicator and reviews the app's timeouts while testing against `claude-sonnet-5-6` in development.